# Design note: the setup of a PR Steward session in an Anthropic-hosted environment

PR Steward is the Claude Code agent that works on open GitHub pull requests, each in a cloud session. This note records four properties of such a session when the environment is Anthropic-hosted, and what each one means for a team.

**The credential sits outside the sandbox.** PR Steward acts on GitHub as a GitHub App, and the app's token is not stored inside the session's sandbox. When the session runs `git` or `gh`, the request goes by default through Anthropic's service, which attaches the token.

**Permission requests are denied.** The session is started in auto mode, in which a model-based check judges commands that no permission rule matches. If the session makes a request for permission, that request is denied. A team should not plan on permission prompts as a place to approve individual actions.

**Comment delivery is filtered, but direct reads are not.** Anthropic's service sends the session comments and reviews from three groups: the author of the pull request, people who have write access to the repository, and bots. The filter covers only what the service sends. A session that reads the pull request directly can also see what anyone else wrote on it, so comments from outside those three groups can still reach PR Steward.

**Instructions come from the default branch.** PR Steward reads instruction files from the repository's default branch. A team that wants to change the instructions PR Steward follows needs to get the edited files onto the default branch, because that is where PR Steward looks for them.